A platform engineer at a game studio switched the nightly localization agent to an environment that the studio hosts itself. Since then no session has been created, although the agent itself was untouched. He lists the failures with Claude Managed Agents (beta):

```bash
curl "https://api.anthropic.com/v1/deployment_runs?has_error=true" \
    -H 'anthropic-version: 2026-10-21' \
    -H 'anthropic-beta: managed-agents-2026-04-01' \
    -H "Authorization: Bearer $ANTHROPIC_API_KEY"
```

Each recent deployment run, the record of the deployment firing, has a null `session_id` and an `error` whose `type` is `self_hosted_resources_unsupported_error`. A run fails with this type when the deployment configures resources but its environment is self-hosted and cannot mount them. The conflict lies between two parts of the setup, the configured resources and the self-hosted environment, so those are what he reviews. The error's `message` field gives a human-readable description.